**Time limits on MCP tasks**

An MCP task, a tool call that a Model Context Protocol server answers with a long-running job, has no Claude Code time limit by default once it's in the background. This applies outside cloud sessions and claude.ai chats. The tool call time limits, including the wall-clock limit and the idle timeout, cover only the period until the server answers the call with the task. If you make Claude wait for the result, they cover the whole task. Answered status checks count as activity for the idle timeout.